**Finding out why a Claude Enterprise plugin scan warned, failed, or errored**

After the Plugins API shows `warn` or `fail` for a plugin, the next question is what the scan objected to, and after `errored`, why no assessment exists. One field answers both: `content_scan.reason`. It may still be `null` on a `warn` or `fail` when the scan reported no concern, and it is `null` for all remaining outcomes, such as `pass`. Spelling varies by request: under the `ce-plugins-2026-09-01` beta, a concern like `guardrail_tampering` arrives as `guardrail-tampering`, with hyphens replacing underscores.